**Q: I'm adapting Anthropic's `k12-lesson-differentiation` skill for our own setup, and we haven't hooked up the Learning Commons Knowledge Graph. I assume the skill won't run without it?**

It will run. The skill uses the Learning Commons Knowledge Graph connector when it is connected, and it is fully functional without it. That connector gives Claude access to academic standards across all 50 states and the progressions beneath them.

The skill handles both cases through a check in Step 0, its silent routing step. There it tells Claude to see whether the connector's tools, such as `find_standard_statement`, are available in the conversation. The result of that check decides which path Step 2 of the skill takes.